**A typo in the variable name**

Saving an environment-variable credential as `NOTON_API_KEY` when `NOTION_API_KEY` was intended cannot be fixed by editing it in a Claude Managed Agents (beta) vault, the platform's credential store. The repair takes two steps. First archive the faulty credential, which purges its secret and releases its key; then create a replacement with the right name. The misspelled field, `secret_name`, is immutable, a status it shares with `mcp_server_url`, `token_endpoint` and `client_id`.